IG Group's marketing team uses Claude to create content and translate it into various languages. Olga Pirog of IG Group said the company needs to produce an immense amount of content in various languages and that Claude's writing and translation capabilities enabled it to scale globally. Anthropic's case study reports that IG Group's marketing teams achieved triple-digit improvements in speed-to-market.